Support for fine-grained tool streaming, the Claude API feature that skips server-side buffering and JSON validation of tool input, extends past Opus, Sonnet and Haiku models. Three Fable models work with it: claude-fable-5-2, claude-fable-5-1 and claude-fable-5. Four Mythos models do as well: claude-mythos-5-2, claude-mythos-5-1, claude-mythos-5 and claude-mythos-preview.